While tidying device profiles, Ibrahim deleted a line from the Claude app's configuration on thirty sales laptops. They jumped to a newer version overnight. He restored the line, but the laptops stayed on the new version and then stopped updating.

The line was `releaseChannel`, set to `staggered`, Claude Desktop's slower release channel. Because `stable` is the default, removing the key has the same effect as moving a device from `staggered` to `stable`: it updates to a newer release. Setting the key only where the device doesn't read it does the same.

Setting `staggered` again doesn't move a device back to the older release. A device on `staggered` that is ahead of the `staggered` release gets no updates until `staggered` passes its version, which explains the pause. Ibrahim's laptops will resume updating at that point.